An IT administrator keeps a spreadsheet of code-scanning projects that were opened to the whole company, with a column for whether colleagues could only look or had complete access. Filling that column by asking project owners is slow.

The Compliance API supplies the value. In `GET /v1/compliance/activities`, the `claude_code_security_scan_project_visibility_updated` activity records a Claude Code Security scan project being shared with the organization or made private. Its optional `access_level` field, a string or null, gives the access level granted to organization members: `read_only` or `full`.

`access_level` is set only when the project was shared, that is, when `action` is `"shared"`. An entry with `action` set to `"unshared"` carries no level, so her script should leave the column blank for those rows. The `scan_project_id` field ties each entry to its project.